**The `currency` field in bid comparison**

`currency` on a supplier bid records the currency the supplier stated, under the supplier-bid contract of Anthropic's claude-for-manufacturing plugin. If it is null, or if the bids span two currencies, the `supplier-quote-request` comparison performs no conversion. Each bid stays in its stated currency, and bids in different or unstated currencies are not ranked against each other. In the contract's worked example, the two bids differ this way:

```yaml
supplier_name: "Example Finishing"
currency: USD
---
supplier_name: "Example Metalworks"
currency: null
```